`client.beta.organization.rbac_groups.delete` is the Python SDK method behind the Admin API request `DELETE /v1/organizations/rbac_groups/{rbac_group_id}`, which deletes a Claude Enterprise group. It needs an Enterprise Admin API key with `write:rbac_groups`. On success, the response holds the group's `id` and `type: "rbac_group_deleted"`. The call returns 400 when the target is a `scim` group, meaning one that your identity provider provisioned and owns.

```python
import anthropic

client = anthropic.Anthropic()

deleted_group = client.beta.organization.rbac_groups.delete(
    "rbac_group_01UvWxYzAbCdEfGhIjKlMn"
)

print(f"id: {deleted_group.id}")
```